**Post-incident review: fewer Claude API spans after a tracing change**

*Background.* A Python service sends user messages to Claude Managed Agents sessions over plain HTTP, without the Anthropic SDK. The Claude API exported its OpenTelemetry spans to the team's observability platform, but they appeared in separate traces, which is the default. The team wanted them nested under the service's spans.

*The change.* The service began copying the active span's context into the request headers, so that the API could read it from the W3C `traceparent` header:

```python
import os
import httpx2
from opentelemetry.trace.propagation.tracecontext import TraceContextTextMapPropagator

headers = {
    "x-api-key": os.environ["ANTHROPIC_API_KEY"],
    "anthropic-version": "2026-10-21",
    "anthropic-beta": "managed-agents-2026-04-01",
    "content-type": "application/json",
}
TraceContextTextMapPropagator().inject(headers)

httpx2.post(
    f"https://api.anthropic.com/v1/sessions/{os.environ['SESSION_ID']}/events",
    headers=headers,
    json={
        "events": [
            {
                "type": "user.message",
                "content": [{"type": "text", "text": "Summarize the open issues"}],
            },
        ],
    },
)
```

*What the team saw.* Nesting worked, but many requests no longer had any API spans.

*Cause.* The header carries a sampled flag along with the rest of the trace context. For the affected requests, the injected flag was off. The Claude API honors that flag: with sampling off, it emits no span for the request and none of the spans that would sit under it. The code was correct, and the API behaved as designed.

*Follow-up.* The team reviewed which of its traces are marked as sampled. One engineer asked whether moving to the Anthropic SDK would avoid the effect. It would not, because the SDK also writes `traceparent`, and the flag in it follows the application's sampler. The team also added the same `inject` call to the request that creates a session.